Remote Control, which connects claude.ai/code or the Claude mobile app to a Claude Code session on your machine, is built to survive interruptions. If the laptop goes to sleep or the network drops, Claude Code reconnects automatically once the machine is online again. The reconnection is not guaranteed in every situation: certain cases listed among Remote Control's limitations are exceptions.